**Once the Files API is on, sandboxes get files automatically everywhere, right?**

Only on Docker Compose. For self-hosted Claude Managed Agents, where the Files API is in preview, copying means moving attached files into a sandbox and moving the agent's outputs back out, and when it starts depends on how sandboxes run:

- **Docker Compose:** copying begins as soon as the Files API is turned on.
- **Kubernetes:** turning on the Files API isn't enough, and copying has to be enabled as its own step.
- **Workers that you start yourself:** these need some other way to move data in and out.

Check which of the three matches your deployment before you count on files showing up under `/mnt/session/uploads`.